**Q: I saw that `configs` entries in the Managed Agents toolset now have a `type`. My requests only send the tool name, `enabled`, and a permission policy. Are they about to fail?**

They continue to work. In the `configs` array of the Claude Managed Agents `agent_toolset_20260401` toolset, each entry is identified by its `name`. The `type` field types the entry, and it's optional. A request whose entries pass only `name`, `enabled`, and `permission_policy` remains valid.

The place to look is your SDK code. In the typed SDKs, `configs` entries became per-tool types with the August 19, 2026 update, the same one that added tool-specific fields such as `max_content_tokens` for `web_fetch` and `user_location` for `web_search`. If you construct entries through SDK types, review that code when you upgrade.